# Design note: two page types in an organization inventory written in Go

**Goal.** The inventory job reads an organization's federation rules, service accounts, invites and users through the Anthropic Go SDK (anthropic-sdk-go), along with the workspaces attached to each rule and each service account.

**Constraint.** These six `List` methods under `client.Organization` do not share a return type. The SDK wraps list results in one of two generic types, `pagination.PageCursor` or `pagination.Page`. Federation rules, federation rule workspaces, service accounts and service account workspaces arrive as `pagination.PageCursor`. Invites and users arrive as `pagination.Page`.

**Decision.** The job gets one generic helper for each wrapper type.

```go
func handleCursor[T any](p *pagination.PageCursor[T]) { /* ... */ }
func handlePage[T any](p *pagination.Page[T])         { /* ... */ }
```

`handleCursor` receives the results of four calls:

- `Federation.Rules.List`, GET /v1/organizations/federation_rules, with elements of `anthropic.FederationRule`.
- `Federation.Rules.Workspaces.List`, GET /v1/organizations/federation_rules/{federation_rule_id}/workspaces, with elements of `anthropic.FederationRuleWorkspace`.
- `ServiceAccounts.List`, GET /v1/organizations/service_accounts, with elements of `anthropic.ServiceAccount`.
- `ServiceAccounts.Workspaces.List`, GET /v1/organizations/service_accounts/{service_account_id}/workspaces, with elements of `anthropic.ServiceAccountWorkspaceMember`.

`handlePage` receives the remaining two. `Invites.List` calls GET /v1/organizations/invites and yields `anthropic.OrganizationInvite` elements, and `Users.List` calls GET /v1/organizations/users and yields `anthropic.OrganizationUser` elements.

**Ordering.** The two workspace lists take a parent ID before their query value, so the job makes one such call for each rule and each service account. The other four take only the context and a query value.

```go
rules, err := client.Organization.Federation.Rules.List(ctx,
	anthropic.OrganizationFederationRuleListParams{})

ruleWorkspaces, err := client.Organization.Federation.Rules.Workspaces.List(ctx,
	federationRuleID, anthropic.OrganizationFederationRuleWorkspaceListParams{})
```

Both `rules` and `ruleWorkspaces` go to `handleCursor` once `err` has been checked.